The chief financial officer of a veterinary software company is helping her bankers prepare a sale and asks what they will need from her before anyone names a possible acquirer.

Her bankers use the buyer-list skill in the Investment Banking plugin of Anthropic's anthropics/financial-services repository, and its first step is to understand the target, meaning the company for sale. That step covers five things. One is the company's description, sector and business model. The second is its revenue, EBITDA (earnings before interest, taxes, depreciation and amortization) and growth profile. The third is its key assets and capabilities: IP, customer relationships, geographic footprint and team. The fourth is the expected valuation range. The last is the seller's preferences, which include a strategic versus a financial buyer, management continuity and timeline. Identifying buyers begins only in the second step.